**Planning question: what can run in parallel with getting the ZDR terms?**

*Engineering is weeks from finishing. I'd like to start the terms process now rather than wait on them.*

Go ahead and start. Offering zero data retention (ZDR) on Claude to your customers ("end customers") has three prerequisites: an organization for end-customer traffic, user profile IDs on requests, and an admin who can accept the terms. You can get the terms while the first two are unfinished.

The admin is the piece to sort out early. Find out who in your company can accept the terms and how to open Anthropic's Verification Portal. While engineering sets up the organization, have them check whether your company's own use of Claude needs an organization separate from the one carrying end-customer traffic.